**Q: Claude uses one tool per reply, right? I planned my Messages API code as an if/else: either it asked for my slow background job or it asked for something quick.**

That if/else will miss calls. A single response from the Claude Messages API can hold several tool calls, which is called parallel tool use, and some of them can be async while others aren't. An async tool is one whose work keeps going in the background.

Suppose a response calls both `run_tests` (takes minutes) and `list_packages` (instant). Decide per call: start the tests in the background and answer with a running result, and answer `list_packages` right away. The test outcome goes to Claude afterward as a late result.

Only some models support async tools, and the SDK's tool runner doesn't, so your own loop handles this.